Before a Monday meeting, an account director at an agency needs to tell a client how their marketing programs stand. He is not a developer. Raw data output full of brackets and field names slows him down, and clicking from one product screen to the next takes time he does not have.

The client uses Adobe Journey Optimizer (AJO), and the Adobe Journey Optimizer plugin in the Claude marketplace addresses both complaints. According to its listing, the plugin turns AJO's retrieve APIs, the interfaces that fetch information from the product, into plain-language answers. The listing says users can then work "without parsing JSON or jumping across product screens." JSON is the structured text format he finds hard to read.

He adds the plugin with the listing's "Add to Claude" button and puts his questions to Claude. The listing also states that the AJO MCP server is in beta.